In Step 1 of the `report-pack` skill, part of Anthropic's Small Business plugin, Claude invokes the `report-builder` skill. `report-builder` owns the report spec, the data pull, the math and the workbook, and `report-pack` tells Claude not to rebuild any of that. The input is either the owner's description of the pack or the name of a saved one. Three things come back: a chat summary, an XLSX workbook and a saved definition.